**Getting a join link to post for your team in Claude**

To post one link in a team wiki, a Slack channel or an email thread so colleagues can join a Claude Team or Enterprise organization, an admin first has to copy it from settings. The route begins at Organization settings > Members with the "Add member" button. Copying is done with the button at the right of the link, after switching on the Invite link toggle if needed. Both are in the "By invite link" tab. SSO organizations don't have invite links.